**`--safe-mode` in the Claude Code CLI**

`--safe-mode` launches Claude Code with your customizations turned off so you can troubleshoot a broken configuration. It is also useful for finding out whether a customization is the cause of automatic model fallback. The flag sets `CLAUDE_CODE_SAFE_MODE`.

```bash
claude --safe-mode
```

Safe mode differs from `--bare` in what keeps working: authentication, model selection, built-in tools, and permissions all behave normally. It doesn't switch off everything, because some managed configuration stays on.